Scope precedence in Claude Code settles what happens when MCP servers with the same name are saved at more than one scope. Claude Code uses a single entry, chosen in the order local, project, user. Approval affects this in interactive sessions. If `rooms` exists both at user scope in `~/.claude.json` and at project scope in the repository's `.mcp.json`, the project entry wins once you approve it, and your user entry is used until then.